**Q: Do the Claude Agent SDK's example session store adapters open their own connections? I need to set my own region and connection pool.**

They don't build the client for you. Each reference `SessionStore` adapter (S3, Redis and Postgres, in TypeScript and Python) accepts a client instance that you have already configured. Credentials, TLS, region and pooling therefore stay under your control. In the TypeScript S3 adapter, for example, the region is set on the `S3Client` that you pass in:

```typescript
import { S3Client } from "@aws-sdk/client-s3";
import { S3SessionStore } from "./S3SessionStore"; // copied from examples/session-stores/s3

const store = new S3SessionStore({
  bucket,
  prefix: "transcripts",
  client: new S3Client({ region: "us-east-1" }),
});
```

Here `bucket` holds the name of an S3 bucket that your AWS account owns.